**Pre-release checklist for middleware that rewrites Claude API conversations**

Middleware that trims, merges or annotates `messages` can break a conversation that contains thinking blocks, the signed blocks that carry Claude's reasoning. Verify each item before shipping.

- [ ] **Assistant turns pass through untouched.** Editing a thinking block, changing block order, or removing one block from a run triggers the error that `thinking` or `redacted_thinking` blocks "in the latest assistant message cannot be modified." Test older turns as well, because the offending block may sit in any assistant turn despite the word `latest`. Filters must let `redacted_thinking` blocks through.
- [ ] **Merging respects roles.** A merge step that folds assistant content into a `user` message causes ``thinking blocks may only be in `assistant` messages``. The block belongs in the assistant message that produced it.
- [ ] **Cache breakpoints skip thinking.** A rule such as "tag the first block" fails with `messages.{i}.content.{j}.thinking.cache_control: Extra inputs are not permitted`. Attach `cache_control` to a block further along, and the preceding thinking is cached with that block.
- [ ] **The request doesn't end on thinking.** A cut-off response can leave thinking as the last block of the closing assistant message, which returns ``The final block in an assistant message cannot be `thinking`.`` Follow it with a `user` message, or drop the truncated message and retry with more `max_tokens`.
- [ ] **Async tool calls survive cleanup.** If such a call was in flight during compaction at a token threshold, changing or deleting it later is one cause of `The block is bound to a different conversation`. Preserve the call and its latest result in `messages` (`Messages` for C# and Go), and put subsequent results in new blocks.